**Four mistaken assumptions about Claude API credentials**

**"No client app can call Claude without a server in between."** An iOS or macOS app can. App Attest lets such an app call Claude straight from the device, and using it involves registering the app. The app receives a short-lived access token that reaches Messages and token counting in one workspace.

**"If a phone app can call Claude directly, my website should too."** App Attest is for iOS and macOS apps. A web app should send its Claude API calls from its own back end, because whoever opens a webpage is able to read any credential in the page's code. In the typical design the browser talks to your server, and the server holds the credential and talks to the Claude API.

**"Every server can use Workload Identity Federation."** Workload Identity Federation (WIF), which gives server, cluster, and CI code short-lived tokens, needs an identity provider. That is a service such as AWS or Google Cloud that issues the workload a signed token saying what it is. On a host that supplies no such token, use a Developer API key, the kind of key that works with the APIs that call Claude.

**"An Admin API key can do everything a Developer API key does, and more."** The two cover different APIs. An Admin API key is for managing an organization and reporting on it, through the Admin API and the Compliance API for instance. Calling Claude is outside its reach, so it can't stand in for a Developer API key in a service that sends messages.